Marek, a freelance developer, prepared for the Claude Academy course "Claude on Google Cloud" by getting a Google Cloud account with Agent Platform access. He assumed those credentials would carry him through every exercise, since the course is about using Claude on Google Cloud. They are not enough for the whole course. Learners also need a Claude API key alongside the Google Cloud account, because the project in the Model Context Protocol section calls the Claude API directly. Marek should have the key ready before he reaches that project, and keep his Google Cloud account as well, since the course lists both as prerequisites.